On Monday morning, Wen finds an automated pull request that bumps one dependency of her team's TypeScript chatbot from 0.36.0 to 1.0.0. She normally merges these bumps after a glance, but the jump in the first digit makes her pause.

The package is `@anthropic-ai/bedrock-sdk`, Anthropic's TypeScript SDK for using Claude on Amazon Bedrock. Version 1.0.0, released on 2026-10-21, added support for the new API version 2026-10-21. The changelog lists that addition both as a feature and under breaking changes, meaning that existing code may need adjusting.

Wen should review and test this upgrade by hand before merging it. The features released afterwards also sit beyond that breaking change: message threads in 1.1.0 (2026-10-22), Claude Managed Agents on Amazon Bedrock in 1.2.0 (2026-12-01), and token counting on the Bedrock client in 1.4.0 (2026-12-16).